The example Kubernetes Operations skill in plugin-dev's enterprise-devops sample plugin (anthropics/claude-plugins-official) lists `kubectl` debugging commands by purpose. Adding `--previous` to `kubectl logs` retrieves logs from a crashed container. The two `kubectl exec` forms execute commands inside a pod, and the two `kubectl top` forms report resource usage for nodes and for pods.

```bash
kubectl logs <name> --previous  # logs from crashed container
kubectl exec -it <name> -- /bin/sh
kubectl exec <name> -- env
kubectl top nodes
kubectl top pods
```